**`--trust-workspace` for `claude ultrareview`**

`--trust-workspace` is a flag of Claude Code's `claude ultrareview` subcommand, accepted from v2.1.309. In a script or CI job, it trusts the folder for that run only:

```bash
claude ultrareview --trust-workspace
```

Append it only for code you trust, because git and Claude Code can then run programs named in the folder's git configuration and project settings. For a pull request whose code you don't trust, run the review from a branch you trust.